The `modelcontextprotocol.io/task` key creates a task in the Model Context Protocol (MCP) proposal SEP-1686 (created 2025-10-20). The requestor, meaning the party sending the request, places the key in `params._meta` with a `taskId` value. It MAY also include `keepAlive`, which says how long after completion it would like the task results kept. SEP-1686 is a historical record of the experimental tasks feature in the `2025-11-25` specification and does not track later changes.

```json
{
  "jsonrpc": "2.0",
  "id": 1,
  "method": "some_method",
  "params": {
    "_meta": {
      "modelcontextprotocol.io/task": {
        "taskId": "786512e2-9e0d-44bd-8f29-789f320fe840",
        "keepAlive": 60000
      }
    }
  }
}
```